**Salesforce in Claude: what the plugin is and what it does**

Salesforce in Claude is a plugin listed in the Claude marketplace. Its listing sums up its purpose in one line: "Sell, market, quote, and serve B2B buyers, all from Claude." B2B stands for business-to-business, meaning that the buyers are other companies. The plugin is generally available on two plans, Claude Team and Claude Enterprise.

Two components are paired in the plugin. One is the Salesforce MCP Server, where MCP stands for Model Context Protocol. The other is a set of prebuilt skills, which come ready-made with the plugin. These skills are intended for four kinds of teams: sales, marketing, revenue and B2B commerce.

The listing names five things that a user can do without leaving the Claude conversation:

- prepare for meetings
- check pipeline
- plan campaigns
- manage quotes and orders
- update Salesforce

The last item shows that the plugin is not limited to looking information up. A user can also make updates to Salesforce from the same conversation.

Builders are a second audience for Salesforce in Claude. Apart from the selling, marketing, quoting and service work described above, they can use the plugin to configure and customize Salesforce itself.